A scrum master closing out a two-week cycle sees three tickets still waiting for a reviewer. He asks whether those count as finished, and how the charts will treat them.

The Canopy build plan (`prompts/canopy/BUILD_PLAN.md` in Anthropic's archived riv2025-long-horizon-coding-agent-demo repository) answers through status categories, the three groups every status falls under: To Do, In Progress and Done. Issues in the Done category are considered resolved. Sprint completion checks the Done category, and reports use categories for their calculations.

Among Canopy's default statuses, In Review belongs to the In Progress category, and the status named Done belongs to the Done category. His three tickets in In Review are therefore not resolved, the sprint completion check would not count them as done, and reports would treat them as work in progress.